**I set `suppressOutput` to True in my hook's return value and can't see any difference. What am I doing wrong, and what do the other control fields do?**

Nothing is wrong with your code: `suppressOutput` has no effect. It is one of three optional control fields on `SyncHookJSONOutput`, the synchronous value that a hook callback returns in the Python Agent SDK. The other two are the ones that carry meaning:

- `continue_` is a `bool` that says whether to proceed. It defaults to `True`.
- `stopReason` is a `str`, the message used when continue is `False`.

A callback that should not proceed pairs them:

```python
from typing import Any
from claude_agent_sdk import HookContext


async def halt(
    input_data: dict[str, Any], tool_use_id: str | None, context: HookContext
) -> dict[str, Any]:
    return {"continue_": False, "stopReason": "Stopped by hook"}
```